**Q: I thought Claude's only job in a RAG pipeline was writing the final answer. Can it improve the retrieval step as well?**

Yes. The Claude Cookbook recipe "Retrieval-augmented generation using Pinecone" (February 18, 2024, Python, written for the older claude-2.1 model) uses Claude before the answer is written. Retrieval-augmented generation (RAG) means fetching stored data and having Claude answer with it. The recipe first searches its Pinecone index with the raw question, calls those results good, and then optimizes further: Claude takes the user's question and generates search keywords from it. The keywords allow a wide, diverse search over the index, which yields more relevant product descriptions. Each keyword is embedded with Voyage AI's voyage-2 model and queried with `top_k=3`, and the collected descriptions go into the prompt for Claude's final answer.